Sisense MCP gives Claude users two ways to get a dashboard into a chat: opening an existing Sisense dashboard, or building one from charts already made in the conversation. The dashboard can then be filtered or given an AI summary. Dashboards handled this way are drafts in the chat, and they are never saved to Sisense.